A student teacher is ready to write a profile of himself for AI to use, and his first impulse is to open a chat and let the AI get started.

In Claude Academy's AI Fluency for K-12 Educators course, the context document (a short, reusable text that tells AI about the educator) begins away from the chat. Step one is about 5 minutes in his own notes, because teaching and judgment about AI are grounded in values. He jots down four things:

- What he most wants students to become because of his teaching, such as independent thinkers or confident learners.
- His most ambitious goal for his classroom.
- Which of those goals careless AI use could undermine.
- One way AI might free up his time for higher-impact work.

He shares these notes with the AI in the next step.